**Add custom connector on Free, Pro, Max, and Ultra plans**

**Add custom connector** adds a remote Model Context Protocol (MCP) server to your own Claude account on a Free, Pro, Max, or Ultra plan (Free allows one). Open the Connectors directory at claude.ai/customize/connectors, select **Add**, then **Add custom connector**. Enter the server URL, plus a name if asked, and click **Continue**. Check the name and sign-in settings, keep **Detected** choices unless the server's documentation says otherwise, enter any credentials, and click **Add**. Finally, click **Connect** if shown and sign in if the server asks. These services are unverified, so review security and privacy guidance first.